An analyst who needs a market sized, and wants the research, the calculations and the finished documents handled together, can give the whole job to Claude Cowork. Prior material is optional. If the analyst already has research or company data, that material becomes the starting point. If not, Claude begins from scratch. Either way, Cowork covers market sizing end-to-end, through to formatted deliverables.